A backend developer named Tomasz copied a request helper from another internal tool that sets only a version header. Now he wants it to read the key and bucket settings of a Google Cloud project that his company uses for Claude on Google Cloud's Agent Platform, and he wonders which headers the call needs.

The Claude API endpoint Get Google-Managed Project Data Controls is in beta. Every request to it must carry the value `google-managed-data-controls-2026-09-01` in the `anthropic-beta` header. The `anthropic-version` header that his helper already sends is optional for this endpoint, so it does not replace the beta header.

```http
GET /v1/organizations/providers/google/projects/123456789012/data_controls
anthropic-beta: google-managed-data-controls-2026-09-01
```

Tomasz adds that header to the helper. His organization must also have proved that it owns the project.